Skills give an agent in Claude Managed Agents (beta) expertise for domain-specific workflows. They are filesystem-based and reusable, and a developer attaches them to the agent. Their job differs from that of permission policies: a Skill supplies expertise, while a permission policy controls when an enabled tool runs.